Running several coding agents at once will demand both new tools and new skills. Development environments will have to display the status of many agent sessions running concurrently, and version control workflows will have to cope with simultaneous agent-generated contributions. Teams will also need to learn task decomposition, agent specialization and coordination protocols. Anthropic lists these requirements in its 2026 Agentic Coding Trends Report, under the trend about single agents evolving into coordinated teams.